**Briefing: where the dcf-model skill finds its cost-of-capital inputs**

**Subject.** The dcf-model skill belongs to the model-builder plugin in Anthropic's financial-services GitHub repository. It directs Claude in building discounted cash flow models, which require a weighted average cost of capital (WACC) blending the costs of equity and debt.

**Order of sources.** The skill tells Claude to look first to MCP servers, if any are configured, for structured financial data from providers like Daloopa. Next come the historical financials that the user provides from their own research. Web search or fetch ranks last and supplies current prices, beta, debt and cash when needed.

**Equity inputs.** Under the Capital Asset Pricing Model (CAPM), cost of equity is the risk-free rate plus beta multiplied by the equity risk premium. Each input has a specified definition:

- The risk-free rate is the current 10-year Treasury yield.
- Beta is the stock's 5-year monthly beta against a market index.
- The equity risk premium is 5.0-6.0%, described by the skill as the market standard.

**Debt inputs.** Three kinds of evidence can determine the pre-tax cost of debt: a credit rating if one is available, the yield at which the company's bonds currently trade, or interest expense divided by total debt from the financials. The rate is then adjusted for tax:

```
After-Tax Cost of Debt = Pre-Tax Cost of Debt × (1 - Tax Rate)
```

**Exceptions.** The debt and cash figures can trigger two special cases. A company holding more cash than debt has negative net debt, so its debt weight may be negative and the WACC calculation adjusts accordingly. For a company without debt, WACC is simply the cost of equity.